**After we swapped in a new operator for our OAuth app, one older worker started failing with `user_profile_not_billable`. Everything else works. Why only that one?**

That worker most likely still authenticates as the operator you replaced. In linked billing (Claude Platform OAuth, beta), the Claude API accepts two credentials on a request that bills a customer: the app's operator service account, meaning the service account that operates your OAuth app, or a customer's access token. A service account that operates no OAuth app, such as a replaced operator, gets 403 `user_profile_not_billable`. An API key that isn't bound to a service account is refused the same way, as is any other credential. The fix is in your request, so change the worker's credential and leave the customer's link alone.